**Q: I'm new to Anthropic's analytics endpoints. When I pull cost per user for our Claude Enterprise organization, how do I tell who each row belongs to?**

Look at the row's `actor` object, which identifies the user the cost is attributed to. In the legacy per-user cost report (`GET /v1/organizations/analytics/user_cost_report`), `actor.type` is always `"user_actor"`, so there is just one actor shape to handle. Its other fields are `user_id` (the tagged user ID, a string), `email_address` (string or null), `name` (string or null) and `deleted` (a boolean). Because the email address and name can be null, `user_id` is the dependable field for matching rows to people.

Calling the report takes a Claude Enterprise plan and an API key with the `read:analytics` scope. New integrations should use `GET /v1/organizations/analytics/cost`.